When a C# project targets Foundry, the relevant part of Anthropic's C# SDK is the Foundry provider. That provider is a package of its own, apart from the core SDK package called Anthropic, and it keeps a separate record of its releases. Among the seven packages in the anthropics/anthropic-sdk-csharp repository, the Foundry provider goes by the name Anthropic.Foundry.